**`DANGEROUSLY_OMIT_AUTH` (MCP Inspector web backend)**

`DANGEROUSLY_OMIT_AUTH` is an environment variable that disables the token check on the MCP Inspector web backend's `/api/*` routes entirely. Only two values turn the check off: `true` and `1`. Any other value leaves it in place. Never combine this variable with `DANGEROUSLY_BIND_ALL_INTERFACES`, the opt-in for binding a wildcard host. The web backend spawns processes and holds OAuth tokens, so anyone who can reach it can drive it.

```bash
DANGEROUSLY_OMIT_AUTH=true mcp-inspector --web
```